A freelance analyst named Wen is letting Claude set up a Claude Code cloud environment for a weather dashboard. Midway through, Claude says it needs the key for the forecast API. The key is already on Wen's clipboard, and the chat box is right there.

The message box is the wrong place for it, and Wen shouldn't paste the key there. When Claude asks for a key during environment setup, it shows a form, and Wen should type or paste the key into that form at claude.ai/code. The form saves the key as a network secret, which is an API key or token stored outside the session's VM that Anthropic's agent proxy adds to requests for the listed hosts. Network secrets exist only in Anthropic-hosted cloud environments.